**Reference card: three starting points for allowing the Claude Console app**

An administrator with the **Service Settings** privilege allows the Claude Console of Claude Models on Google Cloud (Anthropic managed) in the Google Admin console. Every path begins at **Security > Access and data control > API controls**. The next clicks depend on what the Admin console already knows about the app.

| State of the app | Clicks |
| --- | --- |
| Not yet added | **Manage App Access**, then **Configure new app** under **Configured apps**; enter the client ID, click **Search**, and click the app in the results |
| Listed under **Configured apps** | **Manage App Access**, then point to the app and click **Change access** |
| Requested by someone | **Apps pending review**, then point to the app and click **Configure access** |

Only the first row uses the client ID:

```text
713353885684-ipfv4m15r2hpjl35kb76napu1lghk3mc.apps.googleusercontent.com
```

All three paths continue with the same two choices. **Scope** sets which organizational units are covered, and **Access to Google data** sets what the app can reach. When adding a new app, click **Continue** after each choice, then review the settings and click **Finish**.

If you choose **Specific Google data** as the access level, the app can request only what you specify, so enter the complete set:

```text
openid
email
https://www.googleapis.com/auth/claude.api
```

The `email` scope is also written `https://www.googleapis.com/auth/userinfo.email`. The Claude Console requests these three scopes and no others.

Tell the people who are waiting that the new settings may need up to 24 hours before they take effect.